**Q: Our real worry is that the product looks like a rival's. My understanding is that ip-legal's FTO triage raises trade dress too, even though it's a patent tool. True?**

True. When a product's appearance is the risk, the `fto-triage` (freedom-to-operate triage) skill in the ip-legal plugin of Anthropic's claude-for-legal repository tells Claude to cross-flag trade dress as a parallel track. The skill notes that the same facts may amount to a §43(a) product-configuration claim, and it names two requirements for that claim:

- **Secondary meaning:** *Wal-Mart Stores, Inc. v. Samara Bros., Inc.*, 529 U.S. 205 (2000).
- **Non-functionality:** *TrafFix Devices, Inc. v. Marketing Displays, Inc.*, 532 U.S. 23 (2001).

The triage's own analysis remains limited to utility patents.